**How Claude Desktop finds the authorization server for an MCP server**

To sign a user in to a managed MCP server, Claude Desktop needs the authorization server and a value for the OAuth `resource` parameter. Operators must list their authorization server first and set `resource` to the server's URL, or to a parent path on that same origin. Both come from a document found at `/.well-known/oauth-protected-resource` or at the `resource_metadata` URL of the `WWW-Authenticate` header: the protected-resource metadata. A server without this document leaves one fallback, in which Claude Desktop looks on the MCP server's origin for authorization server metadata.